**Settings > Usage in Claude**

Settings > Usage, found at claude.ai/settings/usage, displays progress bars that show how much of the five-hour session limit and the weekly usage limits a person has consumed. These progress bars are available on Pro, Max, Ultra, Team and seat-based Enterprise Claude plans. One exception applies to the Ultra plan, where verified accounts won't see a five-hour session limit.